How does a developer view or alter what the `ant` CLI has saved for each named sign-in to Claude Platform? Those saved records are called profiles, and one family of subcommands handles them. Looking is done with `list` for all profiles and `get` for one, and modifying a value is done with `set`, though setting `workspace_id` does not rebind credentials already issued. All three subcommands sit under `ant profile`.